"Quick Probes" is step 6 of the Meeting SDK Web 5-Minute Preflight Runbook in the Zoom plugin for Claude. It contains three tests. The first is that init/auth (SDK initialization and authentication) succeeds before any join or start attempt. The second is that the join/start flow completes once on the target platform without stale state. The third is that the core media controls, namely audio, video and share, respond to expected events.